Deciding what to reorder, writing purchase orders, drafting emails to suppliers and recording the orders in the books can all be one request to Claude. The Small Business plugin covers that job with a skill that runs `inventory-planner` and `ap-processor`, and it is called `/restock`. Its tools are Expensify, Gmail, Google Calendar, Intuit QuickBooks, NetSuite, Notion, Ramp, Shopify, Square, Xero and Zoho Books.